**Making an unused Claude Code self-hosted runner exit on its own**

*Our autoscaler sometimes starts runners that never get a session. How do I make them quit?*

Set `--exit-if-unused-min <n>` on the self-hosted runner, the process that runs Claude Code cloud sessions on your hosts (self-hosted environments are in public beta on Team and Enterprise plans). The runner then exits after N minutes of polling in which no work was ever assigned to it, which is meant for autoscaler scale-down. The default is `0`, which disables the exit.

Mind the units if you configure it through the environment. The paired variable, `SELF_HOSTED_RUNNER_IDLE_SHUTDOWN_MS`, is in milliseconds, so these two settings mean the same thing:

```bash
--exit-if-unused-min 10
SELF_HOSTED_RUNNER_IDLE_SHUTDOWN_MS=600000
```

When both are present, the flag wins.